**Decision guide: delete one key, or switch off the Claude Compliance API?**

A team retiring an integration has two very different ways to stop it. Deleting the integration's key takes effect on the next request, with no grace period. Switching off the Compliance API uses the **Compliance API** toggle, the same one that enabled it at setup, and it changes how four kinds of data are handled:

| Kind of data | Applies to | Effect while off | Reversible? |
| --- | --- | --- | --- |
| Activity Feed events (organization-wide activity) | The organization | New activity goes unrecorded | No |
| Local session transcripts | Claude Enterprise organizations | Content goes uncaptured | No |
| Access Transparency events | Enrolled organizations | Recorded but unreadable | Yes |
| Plugins, connectors, and connector requests | Admin API reads with `read:compliance_org_data` | Keys can't read them | Yes |

**Delete the key when** the aim is to cut off a single integration. Compliance Access Keys are deleted in the **Keys** section of the API settings page in claude.ai, and Console Admin API keys on the Admin keys page in the Claude Console.

**Consider the toggle only when** the organization accepts the top two rows. Activity and transcripts that aren't captured during the off period can't be recovered later, however short the pause is. Re-enabling resumes recording and capture from that point onward.

**Plan around the bottom two rows** if the toggle does go off. Anyone who reads Access Transparency events, or whose tooling lists connectors through the Admin API, has to wait until the Compliance API is on again. At that point the Activity Feed returns the Access Transparency events, and the Admin API reads work as before.